**Q: How do I run the DPA review in the claude-for-legal privacy plugin? Does it only take uploaded files?**

No, the privacy-legal dpa-review skill accepts a file, a Drive link or pasted text. The command is `/privacy-legal:dpa-review`, followed by the Data Processing Agreement (DPA):

```
/privacy-legal:dpa-review customer-dpa.pdf
```

The skill's description also lists situations in which it should be used: when the user says "review this DPA", "check this data processing addendum", "customer sent their DPA" or "is this DPA okay", or when the user attaches a DPA.